The metrics-review skill in Anthropic's Product Management plugin offers five example North Star metrics (the single measure of a product's core value to users), one per product type. A collaboration tool could use weekly active teams with 3+ members contributing. For a marketplace the example is weekly transactions completed, and for a SaaS platform it is weekly active users completing the core workflow. A content platform is paired with weekly engaged reading/viewing time, and a developer tool with weekly deployments using the tool.